**Q: I maintain an MCP client library. Was SEP-985's well-known URL fallback a win for everybody, or did the work just move to people like me?**

Some of it did move to you, and Model Context Protocol (MCP) proposal SEP-985 (2025-07-16) said so openly. Server developers gained: they avoid complex injection of the WWW-Authenticate header, and integration in distributed environments gets simpler. Client developers pay for that, since a client has to implement metadata discovery logic, probing `/.well-known/oauth-protected-resource` for the OAuth 2.0 protected resource metadata whenever the header is absent. The proposal argued that lower friction for server deployments may encourage broader MCP adoption. As a Final SEP it is a historical record, so verify your client's obligations against the current MCP specification and changelog.